Which OAuth scopes an agent receives through workload authorization grants, a Claude Managed Agents beta available by request on the Claude API, is decided by the MCP server's authorization server. A developer can name the scopes to ask for, such as `tickets:read`, with spaces between multiple values. Asking for none leaves two possible outcomes: the server's default scope is applied, or the request is refused. The place to ask is the optional `scope` field of the `wag` credential.